Sales managers at Amara's company want a panel inside Zoom that lists their team's users, meetings and recordings. Amara, who builds internal tools, already has a frontend that reads details about the current meeting, and she asks where the wider account data comes from.

It comes from the server-side data access layer. In the Zoom Apps architecture guide of the Zoom plugin's zoom-apps-sdk skill, this layer is the Zoom REST API called via the app's backend. It offers the full Zoom API (users, meetings, recordings) and requires OAuth tokens.

So Amara adds a backend, the server half of a Zoom App that handles OAuth, REST API calls and business logic. The backend exchanges an authorization code plus `code_verifier` for tokens and stores them. Her frontend then asks the backend for data, as in the guide's diagram:

```
fetch('/api/data')
```